**Worked example: sizing one reorder with inventory-planner**

This example follows the method of the inventory-planner skill from Anthropic's Small Business plugin (anthropics/knowledge-work-plugins). The item and its figures are hypothetical.

A shop sells a filter. It has 60 units on hand, sold 6 per day over the last 7 days and 4 per day over the last 28, and faces a 14-day vendor lead time. Another 40 units are already on order. Packs hold 24 units at $5 per unit, and the vendor's minimum order is assumed to be met.

**When does it run out?** The higher rate answers this: 60 ÷ 6 = 10 days of cover.

**Which status applies?** The skill weighs cover against lead time to see whether there is still time to order. Since 14 days exceeds 10, the filter is "past the point of no return" and is already going to stock out. The other statuses are "order now" (cover within lead time plus a safety buffer), "order soon" (comfortable, but on the next cycle) and "fine" (no action).

**How much to buy?** The 28-day rate answers this. The default target is 60 days plus lead time, because stock must last from landing until the next order lands: 74 × 4 = 296 units. Using the one-week rate would have given 444 and tied up cash on a possible spike.

**Adjustments.** Inbound stock is always subtracted, since double-ordering a slow item can leave a business with years of it: 296 − 40 = 256. Rounding up to whole packs gives 11 packs, or 264 units, and the line states that it rounded up.

**Cost.** Every recommendation shows dollars because the owner's decision is about cash: 264 × $5 = $1,320. The line names both rates.

The skill then drafts the purchase order and vendor email, and neither goes out without the owner's approval.